`redacted_thinking` names the block that the Claude API can place in a response when some of the reasoning is redacted for safety. It contains encrypted data and has no text, and it gets sent back like any thinking block. Code that identifies thinking blocks has to recognize both types, as in this Python check:

```python
def is_thinking(block):
    return block["type"] in ("thinking", "redacted_thinking")
```

A test for `"thinking"` alone discards the redacted blocks silently and breaks the turn.